The author of a stdio Model Context Protocol (MCP) server cannot tell how long the process will live relative to the user's work. It might match a single conversation, a whole application launch or some other span, and the choice belongs to the host. Moving the same server to HTTP exposes a further gap, since HTTP clients do not each get their own process. These two problems are why SEP-2567, the sessionless MCP proposal created on 2026-03-11, steers stdio servers away from state tied to process lifetime.